`config: {type: "self_hosted"}` makes a Claude Managed Agents (beta) environment differ from a cloud one in networking and in resources. The `networking` block, which on a cloud environment selects `unrestricted` or `limited` egress, does not apply, because you control egress from your own container. Mounting of `file` and `github_repository` resources behaves differently, and so do memory stores, the resource type for persistent cross-session memory.